A hand-written retry after a Claude refusal can be billed as if the conversation had been on the second model from the start. To get that billing, copy the token from the refusal's `stop_details` onto the retry and send the beta header on both calls. The feature is fallback credit, in beta on select models through the Messages API, and you manage it only when the retry code is yours. In Python, the retry looks like this:

```python
response = client.beta.messages.create(
    model="claude-opus-4-8",
    max_tokens=1024,
    cache_control={"type": "ephemeral"},
    messages=messages,
    fallback_credit_token=details.fallback_credit_token,
    betas=["fallback-credit-2026-07-01"],
)
```

Here `details` holds the refused response's `stop_details`.